**Designing the data structure for element refs in my browser executor. One global dictionary, or something finer? When do entries die?**

Key it by tab. In Claude's browser use tool (`browser_toolset_20260801`), your executor assigns references such as `ref_2` and keeps the mapping from each to the underlying node, using an accessibility-node ID, a stored selector, or an equivalent. A reference is scoped to the tab that produced it. It remains valid until one of two things happens: that tab navigates, or its DOM changes materially.

One rule matters when Claude reads the same page again. Leave already-issued numbers alone until the tab navigates. Renumbering earlier than that silently invalidates references Claude still holds. If a reference comes back that you no longer recognize, answer with an error result, since the API can't detect it.